**Can an AWS KMS key for Claude be scoped more narrowly than the whole organization, say to just two workspaces?**

Yes. An AWS KMS key used for customer-managed encryption keys (CMEK) can be limited to specific Claude workspaces. You do this by listing the compartment IDs of those workspaces, so for two workspaces you list their two compartment IDs.

The workspace limit is optional. The standard key policy conditions Anthropic's `kms:Encrypt` and `kms:Decrypt` access on your Anthropic organization ID through `kms:EncryptionContext:anthropic:org_uuid`. Keep that organization condition in the policy, because verification of the key fails without it.